Aisha, a QA engineer, is checking a bug fix for the Anthropic SDK for Python. It arrives with one new test, which exercises only the synchronous client and only the successful case. She needs to decide whether that is enough.

The testing rules in the CLAUDE.md file of the anthropic-sdk-python repository say it is not. A behaviour change comes with a test that fails before the change and passes after it. The negative branch is covered too, so that a wrong implementation fails. Tests also cover every twin, the guide's word for parallel versions of the code: the sync and async clients, and the beta and stable modules.

Aisha runs the test against the old code to confirm that it fails there. She then asks the author for a negative case and for coverage of the async client and of both the beta and stable modules.